Each upload-accepting host that you allow is a possible destination for data from sandbox code, and a Git host is one such case. Add a host only when the agents' commands need it. One host to omit is `api.anthropic.com`: code holding a Developer API key of its own could move data out through it, and the sandboxes work without it. This advice applies to self-hosted Claude Managed Agents on Kubernetes when `cma-values.yaml` sets `egress.mode` to `gateway`, which passes traffic to listed hosts through the egress gateway.